`x-mcp-header`, the annotation from MCP's SEP-2243 (created 2026-02-04) that maps a tool parameter to an HTTP header on Streamable HTTP, is part of the property definition in JSON Schema. It therefore travels with the property when schemas are composed, extended or referenced using `$ref`. A separate metadata structure would have required complex synchronization logic to stay consistent, plus a mapping mechanism such as JSON Pointer or property paths to tie headers to properties. The SEP has Final status and does not track changes made to the protocol afterward.